A family-tree website currently reads a visitor's details once, at the moment of logging in with a Claude account, and never asks again. Its maintainer wonders whether there is more to manage.

For that design the ordinary flow for signing users in with Claude, a beta feature of Claude Platform, is the one to follow. Sign-in connections, the records of lasting links between an app and a user's Claude account, become relevant in four situations:

- The site stores refresh tokens for its users.
- A refresh that worked before now returns an error.
- Access has to end for one user, for example after a token leaks.
- A user asks whether the site is linked to their Claude account.

If the maintainer later starts keeping refresh tokens so that the site can get new ID tokens without another sign-in, connections become part of the work.